An autoscaling rule at a sheet-music transcription startup adds machines when CPU load climbs. Customers still wait, because processor load says little about how many jobs are in line or whether anything is picking them up.

Their agent runs on self-hosted Claude Managed Agents (beta), whose queue statistics answer both questions. Call `GET /v1/environments/{environment_id}/work/stats` from operations tooling outside the worker host, using the organization API key.

For sizing, use `depth`: the items that no worker (a process that claims queued items) has claimed yet. For liveness, use `workers_polling`: the workers that have polled in the last 30 seconds. A rule can add workers as the first number grows and page someone when the second falls to 0.

Spelling depends on the SDK. C# and Go expose `Depth` and `WorkersPolling`, while Java and PHP use `workersPolling`.